**Counting system prompt and tool tokens together with messages**

A token count for a tool-using agent should include three things: the conversation, the system prompt and the tool definitions. On the Claude API all three can be counted in one call. Put the prompt in `system`, the tool list in `tools` and the conversation in `messages`, name the `model`, and a single `input_tokens` figure comes back for the lot. In the Anthropic Python SDK, the method that takes these four arguments is `client.messages.count_tokens`.

```python
client = anthropic.Anthropic()

total = client.messages.count_tokens(
    model=MODEL,            # a model ID
    messages=messages,      # list of {"role": ..., "content": ...} dicts
    system=SYSTEM_PROMPT,   # system prompt string
    tools=TOOLS,            # list of tool definitions
).input_tokens
```